**Q: `terraform destroy` on my Claude Gateway Cloud Run stack halted at the VPC network. It looks like the peering is kept on purpose. Is it?**

It is. The Terraform example in the anthropics/claude-code repository (`examples/gateway/gcp/terraform/`) sets `deletion_policy = ABANDON` on the Private Services Access peering, so the service-networking peering is never torn down automatically. That peering is shared by every private-IP service on the VPC. On the dedicated VPC the module creates, the result is that destroy stops at the network step.

Once the Cloud SQL instance is gone, delete the peering manually and run destroy again, with `<project>` replaced by your project:

```bash
gcloud services vpc-peerings delete --service=servicenetworking.googleapis.com \
  --network=cc-gateway-vpc --project=<project>
terraform destroy
```